# Troubleshooting: finding lessons and quizzes in Building with the Claude API

These entries cover points of confusion in the outline of the Claude Academy course "Building with the Claude API".

**"I see two places that discuss tools."** They are separate modules. Tool use with Claude covers tool functions and schemas, handling message blocks, sending tool results, multi-turn conversations with tools, multiple tools, fine grained tool calling, and the text edit and web search tools. Defining tools with MCP is a lesson in the Model Context Protocol (MCP) module.

**"I can't find the server inspector."** Look in the Model Context Protocol module, directly after Defining tools with MCP. That module also teaches MCP clients, implementing a client, defining and accessing resources, defining prompts, and using prompts in the client.

**"Where is the MCP lesson that sits with the Claude Code material?"** Enhancements with MCP servers belongs to the module titled "Anthropic apps - Claude Code and computer use". It comes after Claude Code setup and Claude Code in action.

**"There are ten modules, but the counter says 8 quizzes."** The count is correct. Eight quizzes exist in total, and the Final Assessment is one of them. The RAG and Agentic Search module and the Anthropic apps module list no quiz.

**"How long is the first quiz?"** "Quiz on accessing Claude with the API" is listed at 6 minutes.

**"Is there a badge?"** Yes, the course has a completion badge.